# Comparison: Formatting and Lint Hooks by Language

Six formatting and linting tools appear in `references/hooks-patterns.md`, a reference file of the claude-automation-recommender skill in the claude-code-setup plugin (GitHub repository anthropics/claude-plugins-official). The file maps files found in a project to recommended Claude Code hooks, which are commands run automatically on Claude Code events. All six recommendations use the PostToolUse event.

| Tool | Language | Detected from | What the hook does |
|---|---|---|---|
| Prettier | JavaScript/TypeScript | `.prettierrc`, `.prettierrc.json`, `prettier.config.js` | Auto-formats on Edit/Write |
| ESLint | JavaScript/TypeScript | `.eslintrc`, `.eslintrc.json`, `eslint.config.js` | Auto-fixes lint errors on Edit/Write |
| Black/isort | Python | `pyproject.toml` with black/isort, `.black`, `setup.cfg` | Formats Python files |
| Ruff | Python | `ruff.toml`, `pyproject.toml` with `[tool.ruff]` | Lints and formats |
| gofmt | Go | `go.mod` | Runs gofmt |
| rustfmt | Rust | `Cargo.toml` | Runs rustfmt |

JavaScript and TypeScript have formatting and linting as two separate entries, Prettier and ESLint, while the Ruff entry combines both jobs in one hook. In Python, `pyproject.toml` can point to either entry depending on its contents: black/isort settings indicate Black/isort, and a `[tool.ruff]` table indicates Ruff. Go and Rust each depend on a single file, and their hooks aim at the standard formatting of each language.

The reference describes its entries as common patterns. For a tool or framework outside its list, it directs Claude to search the web for hooks to recommend.